A subagent report in Claude Code may reach the parent with a security warning at the top. That means the classifier flagged the work or the report, or a separate API safety check refused the review. A different note, asking for the subagent's work to be verified before acting on it, means the classifier was unavailable. Either way the report is delivered. Both additions come from the review auto mode runs when a subagent other than an agent team teammate finishes.